A phishing defense that learns from the email threats it meets in the real world needs something to work out why a detection failed. At one small North American software company, Claude does that job: it diagnoses the failure, helps find the pattern behind the attack and suggests changes for catching similar threats later, first on Claude Opus and, since a November switch, on Claude Fable. The company is Doppel, a Claude Agent SDK user, and Anthropic documents this self-healing system in a customer case study.